`/create-docker-mcp-tunnel`, the command in Anthropic's mcp-tunnels plugin that sets up an MCP tunnel with Docker Compose, instructs Claude to ask which upstream MCP server the tunnel should expose. The question goes through AskUserQuestion and has two answers. With "I have an MCP server already", Claude collects the server's address and picks a route subdomain with the user, such as `wiki`. With "Use the sample server", Claude scaffolds a FastMCP server as the Compose service `hello-mcp` and gives it the route subdomain `echo`.